**Review comments on a change to a Claude API agent loop**

*Change under review:* the application code now ends a task once it reaches a fixed number of model calls. The model is told nothing about this.

**1. The cap has no partner.** A cap on calls per task is a stop: our code enforces it and the model cannot see it. When a stop fires by itself, the task ends with no answer. The counterpart for calls is a last-call message, a signal that the model reads so it can answer before being cut off. Please add it. Keep the cap as well, since a signal is not enforced by anything.

**2. Check the target model before adding that message.** Some Claude models treat harness text (text inserted by the loop, not by the user or the tool) as a possible prompt injection when it sits inside a tool result or directly after one. Confirm how the model we ship handles such text before placing the last-call message.

**3. Where did the number come from?** The cap should be higher than what healthy tasks use. Replay it against recorded tasks and report two counts: how many the cap would have ended, and how many of those had been answered correctly. The second count shows answers we would have lost.

**4. Attach eval results.** Both halves carry a quality risk. A model pressed to finish can answer worse, and each time the cap fires we lose an answer. Run the graded test set with the cap and the message in place.